Claude in Slack, Claude smart reports, Claude Code contribution metrics, and response ratings are all off when a Claude Enterprise organization uses customer-managed encryption keys (CMEK). In Slack, Claude declines requests even if an admin turns the product on. Smart reports and the contribution metrics, which come from GitHub and are in beta, stay off regardless of organization settings. Members can't rate Claude's responses with thumbs up or thumbs down.